February 5, 2027 is the earliest date on which Anthropic may retire the Opus model that it released one year earlier, on February 5, 2026. That model is Claude Opus 4.6. It remains available under the status "Active (legacy)", so an application built on it can keep sending requests. For teams planning a move, the migration target that Anthropic names is the current Opus model, Claude Opus 5.6.